How long are Claude's Slack sessions kept, and where is that changed? Tomasz, a systems administrator at a company on the Enterprise plan, went through every tab of the Claude Tag admin page looking for the answer and came up empty. The control he wants is **Retention period for Claude Tag sessions**, and it sits on a different page: **Organization settings > Data and privacy**, at `claude.ai/admin-settings/data-privacy-controls`.

On the Enterprise plan, two kinds of people can change it. One is an Owner. The other is a member whose custom role sets **Privacy** to **Can manage**. Tomasz checks his own role first. If he is neither an Owner nor in a custom role with that Privacy level, he asks someone who is to adjust the retention period for Claude Tag, the product that runs Claude in Slack.